**Q: I'm adding an MCP server to Claude Managed Agents. Does its credential go in the agent definition, next to the server declaration?**

No, the two are handled in different places. With the MCP connector in Claude Managed Agents, you declare the MCP server on the agent, while the credentials are injected from a vault at the session.

A vault is the Managed Agents piece that holds credentials. Your setup thus has an agent-level part, the server declaration, and a session-level part, the vault-based credential injection. Add the server's credential to a vault, and keep the declaration on the agent. The connector is documented at `https://platform.claude.com/docs/en/managed-agents/mcp-connector.md`.